Model Context Protocol (MCP) is really about who does the work of creating and maintaining tool implementations for Claude. Its key benefit is that MCP Servers, which wrap outside services with pre-built tools, give developers access to sophisticated integrations without their having to build and maintain all of that code. The developer gets the power of tool use, meaning Claude calling tools, with much less development overhead.